**Deciding which collection needs the extra step**

Grace leads a small team that runs search over several collections at a university. One of them holds academic papers and lab reports in which a term is defined on page two and used without explanation on page thirty. She has time to improve only one collection and asks where having Claude describe each passage's place in its document would pay off most.

The technique is contextual retrieval, which adds a Claude-written situating snippet to each chunk before indexing. It brings the most value when:

- sections of a document relate to each other in complex ways
- chunks refer to concepts defined somewhere else in the document
- accurate retrieval depends on understanding the document's structure
- the material consists of technical documents, reports or academic papers

Grace's papers and lab reports meet several of these conditions, so she starts there.